**When answers slip late in a long conversation**

After several hours of building an analytics dashboard, Noor finds that Claude Code seems to have lost track of decisions made at the very start. Its suggestions are weaker than they were in the morning.

The likely cause is a full context window. The context window is the maximum amount of text that the model can consider at once. When it fills up, Claude can no longer see the oldest parts of the conversation clearly, and quality drops.

Noor doesn't have to estimate how close she is, because Claude Code displays a live indicator of how full the window is. Two commands keep it under control. `/compact` condenses the conversation into a short recap when she is mid-task, and `/clear` removes the chat history, with no undo, when she moves to a new task.